Before inventing a selection or form primitive, an agent can check what Vuetify0 (headless, also written v0) already offers. Lists come from `get_vuetify0_component_list`, `get_vuetify0_composable_list` and `get_vuetify0_exports_list`, while guides come from `get_vuetify0_component_guide` and `get_vuetify0_composable_guide`. These five tools are part of Vuetify MCP, the official hosted Model Context Protocol server for the Vuetify ecosystem.